The hook-development skill in Anthropic's plugin-dev toolkit lays out a nine-step workflow for implementing hooks in a Claude Code plugin. Its first step is identifying the events to hook into, such as PreToolUse, Stop or SessionStart. Next comes the choice between prompt-based hooks, which use LLM-driven decisions and are flexible, and command hooks, which execute bash commands and are deterministic. The third step is writing the configuration in `hooks/hooks.json`, and the fourth, for command hooks, is creating the hook scripts.